**I just saved Enterprise Frontier Safeguards with my bucket on a brand-new workspace. Safe to send production traffic?**

Not yet. On Claude Platform on AWS, your bucket selection for Enterprise Frontier Safeguards (EFS, in beta) has to take effect first. Before it does, Sealed Safety Data (prompts, responses, and model reasoning encrypted in Anthropic's format) might land in Anthropic-managed storage. A new workspace doesn't avoid this, and neither does a Legacy Zero Data Retention (ZDR) arrangement.

Send only test requests that contain no sensitive data, and watch your bucket for the first new object under `slab/` or `safeguards-data/slab/`. Keep to test requests for 10 more minutes after it arrives. If another workspace already sends data to that bucket, new objects prove nothing, so ask your Anthropic account team before sending real traffic.